An agent that runs skills in a container can't count on a Claude API message thread (beta) to remember which container it used. Each request needing it has to name it again, since the `id` is not stored, and the list of skills stays as it was when the thread was created. Both go in the `container` field. Server-side fallback calls for a decision before the first turn: use it for the entire thread or skip it entirely. The field in question is `fallbacks`.